Credentials for an Agent Skill, meaning API keys, tokens and passwords, belong in environment variables or a secure credential store. They should never appear in Skill content, whether in instruction files or in scripts. Before deployment, enterprise reviewers check the Skill's files for such values as step five of the review checklist. Hardcoded secrets are rated High concern because they are exposed in Git history and in the context window.